"Can we just repoint the project?" A developer at a field-service scheduling company wants to attach a client's existing Amazon Bedrock project to a newly created identity record, expecting a one-line update.

No such move exists under Enterprise Frontier Safeguards (EFS), where each end customer's Bedrock project is linked to a user profile that identifies them to Anthropic. A linked project can't move to another profile. An end customer who needs a different profile goes through onboarding again with a new profile and a new project: check eligibility, create the profile, create the project, link the two, save the bucket and key on the project, and turn on EFS. Requests then name the new project and the new profile.

The developer should first confirm that the swap is necessary, since the profile shouldn't change at all. When it must, it can't be changed more than once in any 30-day period.